Two things can explain why Claude Code hooks still run after you tried to disable them. First, the project's settings file may override your choice, since only the value left once settings precedence is applied counts. Second, the hooks may come from managed settings, the admin-controlled organization-wide level, and those stop only when the switch is set at that level as well. The switch is a single settings key:

```json
"disableAllHooks": true
```